**Q: Building an allowlist in my config. Which Claude 5-family model IDs accept strict tool use?**

Strict tool use (`strict: true` on a tool definition, which makes tool inputs follow your JSON Schema) is supported on these models:

- **Fable:** `claude-fable-5-2`, `claude-fable-5-1`, `claude-fable-5`
- **Mythos:** `claude-mythos-5-2`, `claude-mythos-5-1`, `claude-mythos-5`
- **Opus:** `claude-opus-5-6`, `claude-opus-5-5`, `claude-opus-5`
- **Sonnet:** `claude-sonnet-5-6`, `claude-sonnet-5-5`, `claude-sonnet-5`
- **Haiku:** `claude-haiku-5-5`

Include `claude-mythos-preview` too, since it also supports the feature. Several Claude 4-series models, such as `claude-opus-4-8` and `claude-sonnet-4-6`, qualify as well if your allowlist reaches back that far. For Claude 5.5 and earlier models, Anthropic provides separate structured outputs guidance.